An engineer on a recipe-planning app configures his Python client to try a backup model whenever Claude declines. Before shipping, he wants to know which of his existing calls the setting actually covers.

The feature he configured is client-side fallback, which is SDK middleware (code that runs around each request) that retries a refused request on the next listed model. It is in beta, and the middleware handles calls to the SDK's beta Messages methods. In the Python SDK, those include `client.beta.messages.create` for a complete response and `client.beta.messages.stream` for a streamed one. He should route the calls that need a backup through those methods:

```python
from anthropic import Anthropic, BetaRefusalFallbackMiddleware

client = Anthropic(
    middleware=[BetaRefusalFallbackMiddleware([{"model": "claude-opus-4-8"}])],
)
response = client.beta.messages.create(
    model="claude-opus-5-5",
    max_tokens=1024,
    messages=[{"role": "user", "content": "Plan three vegetarian dinners."}],
)
```